**I want to join Security posture attestations from the Compliance API to our user table. What identifier do I get, and is it always there?**

The identifier is `attested_by.user_id`, which starts with `user_`. Its sibling field `type` is always `user_actor`:

```json
"attested_by": {
  "type": "user_actor",
  "user_id": "user_01WxYzAbCdEfGhJkMnPqRsTu"
}
```

Your join has to tolerate a `null` `attested_by`, which has three causes. The Compliance Access Key may hold neither `read:compliance_user_data` nor `read:org_audit`. The person's account may be deleted or in the middle of being deleted. Or the endpoint may not return who attested for that organization. A key with only `read:compliance_org_data` can read the results but falls under the first cause.